Picture an app where someone puts question after question to Claude about a code base of around 150k tokens. The material is far above 1000 tokens and stays the same from one query to the next. Those two properties, size over 1000 tokens and reuse, mark the cases where it is most effective to load the context into the Claude API's prompt cache before the user has finished writing. The Claude Cookbook calls that approach speculative prompt caching, and its purpose is a shorter time to first token.